**Bedrock vs. bedrock-runtime for Spanish**

*Two Bedrock entries exist for Claude. Does either one do more for Spanish?*

Neither does more. Amazon Bedrock and Amazon Bedrock (bedrock-runtime) have identical multilingual coverage: Claude's multilingual support is Available on both through the Messages API, for all models, and it is always on there. Spanish gives you no reason to prefer one entry over the other.

They share a limit as well. Managed Agents is not listed for multilingual support on Amazon Bedrock or on Amazon Bedrock (bedrock-runtime). If your Spanish workload is meant to run on Managed Agents, the platforms that list it are the Claude API, Claude Platform on AWS, and Claude Models on Google Cloud (Anthropic managed).